A subtitle-translation tool saves conversations with Claude Opus 5.6 and skips any thinking block whose text is empty, treating it as clutter. On reload, some conversations fail with a 400 error although no message was edited.

The gap is the problem. The prefix check doesn't compare thinking blocks as content, but the ones you send must form an unbroken run. Each block after the first must have the same previous thinking block as when Claude produced it. With blocks 1 to 4:

| Blocks sent | Unbroken run? |
| --- | --- |
| 3, 4 (oldest left out) | Yes |
| 1, 2 (newest left out) | Yes |
| None | Yes |
| 1, 2, 4 | No |

Claude Opus 5.6 rejects a broken run by default. The tool should store and resend every assistant turn exactly as the API returned it, empty thinking blocks included.